**Q: I've installed the partner-built Zoom plugin for Claude from Anthropic's knowledge-work-plugins repository. Which MCP server am I supposed to use for Zoom Docs?**

Use the dedicated `zoom-docs-mcp` server. The plugin's zoom-mcp skill assigns both Zoom Docs jobs to it: creating a new doc and retrieving an existing one. MCP, the Model Context Protocol, is how Claude calls tools on these servers. The plugin defines its bundled Zoom MCP connectors in `.mcp.json`, and its README asks you to export a bearer token for each Zoom surface you want Claude to use before calling those servers. The README lists a separate variable for Docs:

```bash
export ZOOM_DOCS_MCP_ACCESS_TOKEN="your_zoom_docs_mcp_access_token"
```